A cost estimate for a goal-driven Claude Code session has two parts: the spend of Claude's main working turns, and the tokens used to judge the completion condition. The second part is billed on top of the first rather than included in it. Those judging requests go to the provider that the session is already configured to use. The component that makes them is the evaluator behind the `/goal` command.